A Claude apps gateway that won't start, or an older Claude Desktop that reaches no host, can trace back to the allowed-hosts entry types added in v20.3155.1 (2026-12-24). The gateway fails when `gateway.yaml` puts them under the old key name `coworkEgressAllowedHosts`. Earlier desktop versions skip them, so a list built only from them allows nothing; a list from claude.ai's admin settings counts as unset for those versions and for Claude Code in a terminal. The entry types are objects with a `host` and a limit, and the `$packageManagers` value, both in `allowedEgressHosts`.